**Can the alerts from self-hosted Claude Managed Agents go to both our on-call and security inboxes, with a link back to our console?**

Yes to both. In the server's settings file, list the addresses under `recipients` in the `mail` section, and put your console's address in `console.url`:

```yaml
mail:
  host: smtp.example.com
  from: cma-server@example.com
  recipients:
    - oncall@example.com
    - security@example.com
  username: mailer
console:
  url: https://cma.example.com
```

Each risk detection email is sent to every address in `recipients`, and the recipients can see one another. The link in the email points to `console.url`; leave that setting out and the alerts have no link. `host` names your SMTP server, `from` is the sender address, and `username` is the name the server signs in with.